If `fastMode: true` appears in your `~/.claude/settings.json` and you never typed it, Claude Code's `/fast` command is a likely origin: turning fast mode (faster output, higher per-token cost) on with that command stores the key in your user settings. The key is deleted when you use the command again to switch fast mode off. People working through Google Cloud's Agent Platform or Claude Models on Google Cloud (Anthropic managed) won't see this persistence, because on those platforms Claude Code neither saves the key from `/fast` nor honors a saved `true`.